Code that picks up a Claude Managed Agents session created elsewhere needs to know whether the agent continues while tool calls are open. The session response answers this in `async_tools`, which all session responses carry unless they come from a self-hosted Claude Managed Agents server. That server omits the field, so Java, C# and PHP SDK code that reads it there gets an error thrown.